The `quickdesign` skill says that when an avatar is supplied and the setting doesn't change, Claude should edit the avatar, not regenerate it. Compose-style prompts make `nano-banana-2` render a fresh AI-look image that loses the source's lighting, grain and lo-fi authenticity. The skill calls for edit-style verbs:

```
Edit @Image1: add ...
Take @Image1 as-is and only change ...
Keep every pixel of @Image1 except [region]
```

Claude also avoids re-listing scene details the reference already shows and strips quality-upgrade words ("photo-realistic", "studio quality", "8K"), which trigger regeneration.